**Two kinds of output in the CoCounsel Legal deep research skill**

The `cocounsel-legal:deep-research` skill, which runs Westlaw Deep Research from Claude, treats progress messages and the final report differently. Claude words the progress messages itself, and it leaves the report untouched.

**Progress messages.** After the research starts, the skill has Claude announce that deep research is underway and restate the legal question briefly, in natural, professional language. The `conversation_id`, which identifies the research session, stays out of that message. As the work proceeds, Claude narrates the research process in plain language and speaks up only when a step has finished or a new one has begun, so the same status is never repeated. The `research_plan`, which holds the steps of the research, has a fixed layout: a markdown unordered list with one item per line, each line prefixed with '- '. A blank line goes before the list and another after it. The list form gives the steps clear visual separation, and the blank lines let it render cleanly.

**The final report.** The report arrives in the `answer_text` field, and the skill requires it to be presented verbatim. Claude pastes the contents with no edits, additions, removals or restructuring. The payload contains markdown, HTML anchors, inline anchor citations, blockquoted source excerpts and horizontal rules, and the skill states that "every element is intentional and must remain."

| | Progress messages | Final report |
|---|---|---|
| Wording | Claude's own plain language | `answer_text` as delivered |
| Formatting | `research_plan` as a markdown list | Every element preserved |